Token refresh in the Claude Office add-ins for Excel, PowerPoint, Word and Outlook is automatic on most third-party connection paths. A bootstrap endpoint, which supplies gateway configuration to the add-in, handles it for an LLM gateway. Microsoft Entra ID handles it for Amazon Bedrock, keyless Microsoft Foundry, and Entra gateways managed from the Enterprise Admin Console. Google OAuth handles it for Vertex AI. The exception is a gateway token entered manually in the add-in UI, which does not refresh automatically. Claude Code supports helper scripts for rotation instead.